To have a repo on disk in Claude Managed Agents, a developer gives its URL, optionally a `mount_path` and a `checkout`, and provides the token when setting up the session; the resource type is `github_repository`. To seed an individual file, the developer uploads it with the Files API and then mounts it with a resource shaped as `{type: "file", file_id, mount_path}`. The agent can read a file seeded this way but cannot modify it.